**How is programmatic tool calling billed?**

*Trying to budget. If my tool hands a huge JSON payload to Claude's script, do I pay input tokens on all of it? And does the feature have its own price?*

No on both counts. Programmatic tool calling, the Claude API feature where Claude's code invokes your tools within a code execution container (tool version `code_execution_20260120` or later), is priced the same way as code execution.

Results returned to programmatic calls are left out of your input and output token usage. What counts is the final code execution result and Claude's response. If the script reduces your large payload to a few printed lines, those lines are counted and the payload itself is not.